Curious how often its tooling looks at plugins, a recruiting agency's developer tries to tally read traffic from the event feed. The totals are far below the number of calls in the client logs.

The Compliance API Activity Feed for Claude Enterprise records just one kind of read through the Plugins API. `claude_plugin_archive_accessed` is emitted when the archive of a member-owned plugin is downloaded. Listing plugins, looking one up, reading shares or installation settings, and every other read leave no event.

Even that one event has a caveat: a record is not guaranteed. A download of a member's plugin through `GET /v1/organizations/plugins/{plugin_id}/versions/{version}/content` might have no matching entry, so a missing event does not show that no download happened. For an exact tally, the client's own logs remain the thing to count.